Every day, an alert fires at a furniture retailer whose staff use a Claude-powered inventory assistant: Anthropic tried to take on an IAM role and was denied. The on-call engineer considers loosening the roles to quiet it.

He should leave them strict. The retailer's Amazon S3 bucket is customer-owned storage under Enterprise Frontier Safeguards, which is in beta. **Test setup** and Anthropic's daily bucket check deliberately send requests where the external ID or the source identity (the value naming the kind of work) is missing or wrong. The roles must refuse those requests, so such denials are expected.

One case deserves attention. When a refused request has the retailer's external ID and a source identity that the role accepts, the refusal is not expected. It might mean an AWS organization policy is blocking Anthropic. He inspects those two values on each denial before escalating.